Seeing deprecation edits for a Model Context Protocol feature in `schema/draft/` or `docs/specification/draft/` does not mean the feature is already Deprecated. Those draft changes show that its deprecation SEP has reached Final and that the deprecation is scheduled. The actual transition waits until the specification revision containing the edits is released as Current. This two-step sequence, scheduling at SEP finalization and taking effect at revision release, is laid down by SEP-2596, the Specification Feature Lifecycle and Deprecation Policy, which was created 2026-04-17 and is Final.